**We have no SDK in our stack and normally make plain blocking calls. Is that fine for resumable turns, or do we have to deal with events?**

Stream them. Requests that use Resumable Messages, a beta of the Claude API enabled by the `resumption-2026-10-08` header and `"resumption": {"type": "enabled"}`, should be streamed like any other long request, and that applies to the first request and each resuming one. Without an SDK, you build every response from its stream events, and one rule comes with that job: when a block closes with `incomplete: true`, leave it out of the `content` that you assemble. Such a block was cut off before it finished. Only complete blocks go back in `messages`, and the API replays the incomplete one when you resume with the token.